A program manager at a university's IT office is drafting next year's team plan. Her developers now hand most coding tasks to AI agents, and the old processes and team structure no longer seem to match the work. She wants to hear from a leader whose team has already been through this shift.

Fiona Fung, Director of Engineering for Claude Code and Claude Cowork, spoke about it at Code w/ Claude SF 2026. She walked through how the team's processes and structure changed once agentic coding, in which AI agents carry out coding work, became the default way of working. The article "Running an AI-native engineering org," dated June 3, 2026, covered the talk, so the program manager can read about it without having attended. It bears on both parts of her plan, since Fung addressed how the team works as well as how it is organized.